`permissions.disableBypassPermissionsMode` is the Claude Code setting that every template in the `examples/mdm` directory of the anthropics/claude-code repository encodes. The files differ in format, since they target different mobile device management (MDM) and policy tools, but they all carry this same minimal example:

```
permissions.disableBypassPermissionsMode
```

The README for these community-maintained templates, which may be unsupported or incorrect, points to the settings reference for the full list of keys and to the sibling `../settings` directory for more complete example configurations.